**`schema_enforcement_failed`: two things not to do and one to do**

`schema_enforcement_failed` can end a response on models later than Claude 5.5 in the rare case that output doesn't match your schema. If a stream has already sent part of a strict tool call, you can get an `error` event instead. On a message thread (beta), don't execute the response's tool calls and don't continue from it, even when the API stored it. Do send a create request for a new thread, excluding that response and finishing with your last message.